On the thinking configuration of a Claude API request, the `display` field governs what goes out over the stream while the model is thinking. It matters because streaming alone does not remove the opening gap: when the model thinks before answering, a streamed response can start with seconds of nothing. The field chooses between nothing readable, a readable summary of the thinking, and the short progress notes that some models write between tool calls. Its exact values, supported models and defaults are listed in the Claude Platform thinking documentation and should be checked before use.